A graduate student, Kwame, has Claude Code analyzing a simulation script when the connection goes quiet and the waiting countdown reaches zero. Nothing had been written on screen yet, and he wonders whether to resend the question himself.

At the end of the `Waiting for API response` countdown, Claude Code aborts the stalled connection, and the outcome depends on how far Claude got. In Kwame's case, Claude had not completed a block of text or a tool call, and had not started one after finishing its thinking. At that early stage Claude Code either retries the request on its own or ends the turn with an error. Kwame can watch which of the two happens before sending anything.

The opposite end is simpler. When the abort comes after Claude has finished the response, Claude Code ends the turn normally.